A Slack channel can exist in a workspace and still be absent from the channel listing that the Claude API returns for Claude Tag. The reason is that a channel appears there only once it is set up, while Slack remains the holder of the full set of the workspace's channels. This filtering is the documented behavior of the beta List Slack Channels endpoint, `GET /v1/organizations/claude_tag/slack_channels`.